**Q: How do I stop a Claude Managed Agents session from running up a huge bill? And is the session dead once it hits the limit?**

Set a session budget, which is a hard cap on what the session can spend, priced at public list rates. The amount is given in cents, so "500" means $5.

Hitting the cap does not end the session for good. It pauses with the `budget_reached` stop reason instead of starting new model requests, and it resumes when you change or remove the budget. Deployments accept the same budget and apply it to each session they start, so the cap holds per session. Budgets became available on August 7, 2026.